**A tag change with no matching activity**

A project's tags might have changed with no record of it in the Compliance API Activity Feed, if the Claude Admin API request returned a `503` error yet made the change. Otherwise, each beta project tag request that changes something adds exactly one activity. Setting or removing tags produces the `type` `claude_project_tags_updated`, while adding a value to a tag key's list produces `claude_project_tag_key_values_updated`.